A person invited by email who accepts commenter or editor access to a published Claude artifact may belong to an organization other than the one that owns the artifact. When such an outsider acts on the artifact's comments, the Claude API's compliance feed (`GET /v1/compliance/activities`) flags it by setting a boolean to true on the `claude_artifact_commented` record. The flag is named `actor_outside_organization`. Since it is missing from older events, code reading the feed should interpret a missing value as false.